The Model Context Protocol (MCP) provides standardized integrations to external services and handles authentication and API calls automatically, according to Anthropic's September 2025 article "Building agents with the Claude Agent SDK." A developer can therefore connect an agent to tools like Slack, GitHub, Google Drive or Asana without writing custom integration code or managing OAuth flows.